Kofi is launching a podcast and has no artwork yet. He wonders whether a Claude plugin he came across could dream up a cover picture from a description, add an intro jingle, or at least draft text for an image generator.

If the plugin is ZSky, the answer is no on all three counts. Its Claude marketplace listing states: "The plugin generates no images, video or audio and writes no prompts." ZSky finishes images the user already has, so it needs an existing file to begin. Kofi would first have to obtain a picture some other way. Once he has one, ZSky's listed features apply, such as turning that image into a cover with a correctly spelled headline or producing exact sizes.